**Q: Plugin Management plugin: what's in it?**

The Plugin Management plugin in the Claude marketplace includes two skills, which its listing names under "What's included":

- `cowork-plugin-customizer`, which customizes a Claude Code plugin for a specific organization's tools and workflows.
- `create-cowork-plugin`, which guides users through creating a new plugin from scratch in a cowork session.

The two divide the work between them. One fits a plugin to a particular organization, and the other builds a plugin that does not exist yet. Together they match the plugin's stated purpose of creating, customizing and managing plugins tailored to an organization's tools and workflows.